A meal-tracking app reads food labels with Claude and stores the result as JSON. The product name arrives correctly, but `nutrients` is `{}`. The developer had declared that field as an object without naming anything inside it, expecting the model to add whichever nutrients it found.

With structured outputs on the Claude API, a field that comes back as an empty object has two fixes. When the keys are known, list them in the schema:

```json
{
  "type": "object",
  "properties": {
    "protein": {"type": "string"},
    "fat": {"type": "string"},
    "sugar": {"type": "string"}
  },
  "required": ["protein", "fat", "sugar"],
  "additionalProperties": false
}
```

When the keys aren't known ahead of time, use an array instead. Labels that list unpredictable vitamins and minerals suit that second form, with one entry per nutrient holding its name and amount. Allow `null` for any required value that a label might omit.